The IT consultant for a six-lawyer firm is asked where Claude's legal plugin actually puts its client files, so that she can find them on a partner's laptop.

For Anthropic's `litigation-legal` plugin, all matter data lives under one directory:

```
~/.claude/plugins/config/claude-for-legal/litigation-legal/
```

At the top of it sits `CLAUDE.md`, the practice-level practice profile. Beside that file is a `matters/` folder. Each matter, meaning one client or engagement, has its own folder at `matters/<slug>/`, where the slug is a lowercase hyphenated name such as `acme-msa-2026`. Also inside `matters/` is `_archived/`, which holds a `<slug>/` folder for each closed matter. Those archived matters are readable but not active. A matter that the partner closed with `/litigation-legal:matter-workspace close <slug>` will therefore be found at `matters/_archived/<slug>/` and no longer directly under `matters/`.